After a phishing email circulated at a furniture manufacturer, the IT manager wants staff to reach the company's Claude Enterprise organization only from the factory, the head office, and the VPN.

Claude Enterprise has its own IP allowlist, in beta, which makes a stolen sign-in much harder to use. Only an owner or primary owner can change it; admins can't. The settings are in claude.ai, on the **Organization and access** page under **Organization settings** (claude.ai/admin-settings/organization#ip-allowlist).

The owner turns on the **IP allowlist** toggle, clicks **Add IP range**, and enters the public addresses or ranges separated by commas, such as `203.0.113.5, 203.0.113.0/24`. After pressing Enter, the owner clicks **Save** and confirms. Until that save, the toggle and the entries have no effect. The list covers the entire organization, owners included, so the network that the owner is connecting from belongs on it too.